# Worked Example: A Zoom Chatbot Command That Lists Team Chat Channels

A Zoom Rivet app needs a chatbot command that replies with the names of the user's channels. Handling chatbot commands while also doing Team Chat API lookups is the case covered by the Multi-Client Pattern (Two Modules, Two Ports), an example in the rivet-sdk skill of the partner-built Zoom plugin in Anthropic's knowledge-work-plugins repository.

**Setup.** The app constructs `chatbotClient` (a `ChatbotClient`) and `teamchatClient` (a `TeamChatClient`). Both are given identical credentials:

```javascript
clientId: process.env.RIVET_CLIENT_ID,
clientSecret: process.env.RIVET_CLIENT_SECRET,
webhooksSecretToken: process.env.RIVET_WEBHOOK_SECRET_TOKEN,
```

**The command.** The chatbot client registers `channels` through `onSlashCommand`, passing the name and an async handler:

```javascript
chatbotClient.webEventConsumer.onSlashCommand("channels", async ({ say, payload }) => {
  const result = await teamchatClient.endpoints.chatChannels.listUsersChannels({
    path: { userId: payload.userId },
  });

  const names = (result.data?.channels || []).map((x) => x.name).join(", ");
  await say(`Channels: ${names || "none"}`);
});
```

**Tracing it.**

1. The handler destructures two values: `say`, which sends the reply, and `payload`.
2. Although the handler belongs to the chatbot client, the lookup runs on the other client. It calls `listUsersChannels` under `teamchatClient.endpoints.chatChannels`, with `payload.userId` as the `userId` in `path`.
3. The expression `result.data?.channels || []` yields the channel list, or an empty array if the list is missing.
4. Each channel is mapped to its `name`, and the names are joined with a comma and a space.
5. `say` sends `Channels: ` followed by the names. With an empty list the joined string is empty, so the reply reads `Channels: none`.